**Q: We keep our agent definitions in files and sync them with `ant apply`. We're moving to Amazon Bedrock. Do we need a second set of files, and will everything carry over?**

The same files work, but not every resource type does. Anthropic CLI 2.15.0, released on 2026-12-01, let `ant apply` create, update and archive agents and memory stores on Amazon Bedrock from the same files as elsewhere. This applies when `--bedrock-region` (or `ANTHROPIC_BEDROCK_REGION`), the setting that sends requests to Amazon Bedrock in a region, is in use.

Four kinds of resource make it halt: `ant apply` stops at a skill, an environment, a vault or a deployment, because Amazon Bedrock doesn't have those. Check your files for them before you run it against Bedrock.